Clips of 4 to 15 seconds, along with identical resolution and aspect ratio choices, are available on both Seedance 2.0 models that the QuickDesign skill compares, so those settings do not separate them. Voice continuity does. The skill's model card notes that the image-to-video model, `seedance-2.0-i2v`, has native audio yet lacks any voice continuity primitive, while its duration grid, resolutions and aspect ratios equal those of the reference-to-video model `seedance-2.0-r2v`.